**Reversing a Claude Tag allow entry so that it covers all ports, methods, and paths (Python)**

An allow entry in a Claude Tag Bundle can become a block entry that matches every request to the same hosts, with a single update call. The hosts are left out of the call, so they keep their stored values.

```python
client = anthropic.Anthropic()

domain = client.beta.organization.claude_tag.bundles.domains.update(
    "apr_01Tk7mWb4XcQ9dF2yLs8Vn3e",
    bundle_id="capp_011CZkZjLP1cWxj5EtMmdgbq",
    match={"ports": None, "methods": None, "path_patterns": None},
    action={"type": "block"},
)

print(domain.action.type)
```

In this beta API for Claude Enterprise organizations only, the combination that does it is `None` for `ports`, `methods`, and `path_patterns` plus `action={"type": "block"}`.